# Design note: upstream routing in Claude apps gateway

**Context.** Claude apps gateway is Anthropic's self-hosted gateway for Claude Code. An upstream is a model provider to which the gateway forwards inference. This note describes how clients stay independent of the upstream.

**One protocol on the client side.** Clients always speak the Anthropic Messages API to the gateway. Translation for each upstream happens in the gateway, and so does failover from one upstream to another.

**Six kinds of upstream.** The gateway can forward to:

- Amazon Bedrock
- Claude Platform on AWS
- Claude Models on Google Cloud (Anthropic managed)
- Google Cloud's Agent Platform
- Microsoft Foundry
- the Anthropic API

**Credentials stay with the gateway.** Developers hold no API keys or cloud credentials. They authenticate through corporate single sign-on and get short-lived bearer tokens, while the key or credential for the upstream lives only in the organization's infrastructure.

**Consequence for operators.** A laptop knows the gateway rather than the provider behind it. Operators can move to another region, switch providers, or reorder failover, and developers neither notice nor reconfigure anything.

**Request contents.** Claude Code sends `anthropic-beta` values and request fields along with its requests. Claude apps gateway forwards them, and operators do not maintain their own allowlist of what may pass. The gateway is tested alongside each Claude Code release. For any other gateway, Anthropic documents which headers and body fields must be forwarded and what stops working when they are stripped.